# Briefing: Gambit Robotics and Its Claude-Powered Kitchen Device

**The company.** Gambit Robotics was founded in January 2025 by Nicole Maffeo and Eliot Horowitz. Maffeo's background covers finance, computer vision and ML infrastructure at Google AI research. Horowitz is the founder and former CTO of MongoDB and the CEO of Viam.

**The product.** Anthropic's case study "Gambit Robotics builds a real-time sous-chef with Claude" describes an AI kitchen device that coaches home cooks step by step while they cook. It guides them through any recipe in real time by combining a camera, thermal sensors and voice, with Claude powering the guidance.

**The hardware.** The device is a custom platform with these components:

- an RGB (color) camera
- a thermal camera
- a microphone and speaker

Claude processes what these components capture in order to guide a user through a recipe, whatever source that recipe came from.

**Reported results.** The case study gives three headline outcomes:

| Measure | Reported result |
|---|---|
| Successful recipe parses across Gambit's pipeline | ~97%+ |
| Share of Gambit's code written with Claude Code | 90% |
| Time to a working prototype | Within days of first integrating Claude |

A recipe parse here means reading a recipe and pulling out its ingredients, steps, times and temperatures. The case study does not name the Claude model version behind these figures.